**Reference: where you can offer Enterprise Frontier Safeguards and with which Claude models**

Enterprise Frontier Safeguards (EFS) lets a company that serves Claude give its eligible customers supported models, with safety data stored in a bucket that the company or the customer holds. Offering it is in beta and falls under the company's agreement with Anthropic, for example the Commercial Terms of Service and the Service Specific Terms.

| Platform | Status |
| --- | --- |
| Claude API | Beta |
| Amazon Bedrock (bedrock-runtime) | Beta, with its own setup steps |
| Claude Platform on AWS | Beta |
| Claude Models on Google Cloud (Anthropic managed) | Beta |
| Claude Models on Google Cloud (Google managed) | Beta, with its own setup steps |

Sixteen models are supported, grouped here by family:

- **Fable:** `claude-fable-5-2`, `claude-fable-5-1`, `claude-fable-5`
- **Opus:** `claude-opus-5-6`, `claude-opus-5-5`, `claude-opus-5`, `claude-opus-4-8`, `claude-opus-4-7`, `claude-opus-4-6`, `claude-opus-4-5-20251101`
- **Sonnet:** `claude-sonnet-5-6`, `claude-sonnet-5-5`, `claude-sonnet-5`, `claude-sonnet-4-6`
- **Haiku:** `claude-haiku-5-5`, `claude-haiku-4-5-20251001`

One condition narrows the platform table. For a company with a Business Associate Agreement (BAA) with Anthropic, EFS is not currently available on Amazon Bedrock or on Claude Models on Google Cloud (Google managed). On Claude Platform, a BAA doesn't lift the requirement about protected health information (PHI): accepting the terms gives EFS access only to organizations that don't process it.